**Q: I expected the cancellation event for a Claude Code Security scan to give me a scan ID like the start event does. Where is it?**

The cancellation event is described at the project level, and its fields don't include `scan_id`. In the Compliance API activity feed (`GET /v1/compliance/activities`), `claude_code_security_scan_cancelled` records that in-flight Claude Code Security scans were cancelled for a project. It identifies that project with `scan_project_id`, the tagged ID of the scan project, and it includes a numeric `scans_cancelled` field. By contrast, `claude_code_security_scan_created`, the activity for a scan being started, carries both `scan_id` and `scan_project_id`. The field that the two types share is `scan_project_id`.